**Can the thinking budget equal `max_tokens`?**

*Older Claude model, one that predates adaptive thinking. I set `max_tokens: 2048` and want to give all 2048 to reasoning.*

No, the budget must be strictly smaller than `max_tokens`. The fixed-budget form of extended thinking in the Claude API, `thinking: {type: "enabled", budget_tokens: N}`, has two limits: N is at least 1024, and N is less than `max_tokens`. To keep a budget of 2048, raise the ceiling:

```typescript
const response = await client.messages.create({
  model: OLDER_MODEL_ID, // placeholder for your older model
  max_tokens: 4096,
  thinking: { type: "enabled", budget_tokens: 2048 },
  messages: [{ role: "user", content: "What is 64 * 519?" }],
});
```

Keep this TypeScript shape for older models. Fable / Mythos 5/5.1/5.2, Opus 4.6+, Sonnet 4.6+ and Claude Haiku 5.5 use adaptive thinking.